Sharing a JWKS (signing key set) does not make the two Microsoft Entra issuer URLs interchangeable. A v1.0 token says `https://sts.windows.net/<TENANT_ID>/` in `iss`, a v2.0 token says `https://login.microsoftonline.com/<TENANT_ID>/v2.0`, and discovery mode works with either one. Anthropic still requires an exact match during Workload Identity Federation, so a token whose `iss` is the v1.0 URL cannot be exchanged for Claude API access against an issuer registered with the v2.0 URL. Take the string exactly as the decoded token carries it and enter it as the federation issuer's `issuer_url`.